**Letting Claude check its own interface work**

A solo founder has Claude building the checkout pages of an online plant shop. After every change she opens the site, clicks through the cart and reports what she sees. That routine worked for short tasks, but she now wants runs that last hours without her watching.

Anthropic's prompting guidance for current Claude models explains that as autonomous tasks get longer, Claude needs a way to verify correctness without continuous human feedback. The answer is to provide verification tools. For user interface work, three helpful options are the computer use tool, the browser use tool, and a browser automation MCP server, which gives Claude browser control through an external tool server.

She equips her agent with one of these and asks Claude to verify the checkout pages after building them, taking over the clicking she did by hand.